**Everyone in my feed says multi-agent search beats a single model on cost. Any measured counterexamples?**

Anthropic reports two, both with Claude Fable 5 running alone against an orchestrator setup, where a lead model delegates work to a worker model.

On the full, harder BrowseComp set of browsing problems, Fable 5 alone reached the accuracy of the orchestrator configuration measured on that set at 22% to 30% lower cost. On DeepWideSearch, whose questions combine many-row collection with multi-hop retrieval, Fable 5 at `low` effort matched an orchestrator with a Claude Sonnet 5 worker at 29% lower cost.

Delegation did come out cheaper elsewhere: on 10 selected BrowseComp problems that Fable 5 reliably solved alone, it cost about half as much on average.